An organization on Claude Enterprise can decide centrally which MCP (Model Context Protocol) servers Claude Code may use. To block one server, list it in the managed setting `deniedMcpServers`, as in `[{"serverName": "filesystem"}]`. To permit only an approved set, matched by name, command or URL pattern, use `allowedMcpServers`, as in `[{"serverName": "github"}]`. If the managed allowlist should be the sole one honored, a boolean does that, though deny lists from every source keep merging. The boolean, set to `true`, is `allowManagedMcpServersOnly`.